Before each release of a library-lending app, someone has to alter the database tables, and the steps break if they run out of order. The engineer handing this chore to Claude has so far written only "migrate the database carefully."

That wording leaves too much open. In an Agent Skill on Claude Platform, work of this kind calls for low-freedom instructions, meaning a specific script with few or no parameters. Low freedom applies when operations are fragile and error-prone, when consistency is critical, and when a particular sequence must be followed. The `SKILL.md` entry gives the command and forbids changes to it:

````markdown
## Database migration

Run exactly this script:

```bash
python scripts/migrate.py --verify --backup
```

Do not modify the command or add additional flags.
````

The final line rules out both editing the command and extending it.